**Q: A teammate wants to look at our Claude Enterprise security center. I figured I'd have to promote her to Owner for that, which feels like a lot. Is that the only way?**

No, she doesn't have to be an Owner. With role-based access controls in Claude Enterprise, your organization can create a custom role, such as a security auditor, that lets people view the security center without making them an Owner. The security center compares your organization's Claude Enterprise settings with Anthropic's configuration best practices and shows each control's status. Anthropic described the custom role option on December 9, 2026, when it announced that the security center was generally available.